An order-paperwork app checks Claude's proposed form edits with a script that prints only "invalid" on failure. The developer notices this message says nothing about what needs to change. The app relies on an Agent Skill, a directory with a `SKILL.md` instruction file and scripts that Claude runs through bash, and the script is its validation step for a plan file written before edits are applied.

Validation scripts in an Agent Skill should be verbose and give specific error messages, because those messages help Claude fix the issue. A useful message looks like this:

```text
Field 'signature_date' not found. Available fields: customer_name, order_total, signature_date_signed
```

It names the field that failed and lists the valid alternatives, including the similarly named `signature_date_signed`. The developer should rewrite each failure case in the script to state the exact problem in comparable detail.